**"Put every Claude setting in this Mac's machine profile": what does it mean?**

*Q: I'm new to managing Macs. A user on Claude for Government opened Claude Desktop and got a message starting "Ask your IT administrator to put every Claude setting in this Mac's machine profile". What am I supposed to change?*

A: That Mac has a user-level configuration profile setting keys that its computer-level profile doesn't contain. You have two ways to clear it: copy those keys into the computer-level profile, or remove the user-level profile. Then have the user fully quit Claude Desktop and reopen it.

Claude Desktop versions earlier than 19.9903.0 report the same condition differently, with a box that begins "Claude's settings on this Mac need attention from your IT administrator". The cause and the fix are identical.